**Need the tunnel domain for a test request. Installed the MCP tunnel chart with federation. kubectl one-liner?**

Decode it from the `mcp-tunnel` Secret, where the setup component stores it on a programmatic-access install of the chart for MCP tunnels on Claude Platform (research preview):

```bash
kubectl -n mcp-tunnel get secret mcp-tunnel \
  -o jsonpath='{.data.tunnel-domain}' | base64 -d
```

A browser works too. Go to the MCP tunnels page in the Claude Console at `platform.claude.com/workspaces/default/resources/mcp-tunnels`, use the workspace picker in the sidebar to select the workspace holding the tunnel, and open the tunnel's detail page, which shows the domain. Your test URL then takes the form `https://<route>.<your-tunnel-domain>/<path>`, with `<route>` being a key from `gateway.config.routes`.